"Is that the end of it?" a film-festival submissions platform's lead developer asks after Anthropic declines to switch on the registration prompt for filmmakers who add the festival's connector in Claude. She has begun sketching a workaround with a link pasted into a welcome message.

The refusal isn't permanent. In sign-up from your connector, which belongs to the Signing in with Claude beta, Anthropic reviews a connector before it turns on the **Continue with Claude** dialog box. When the **Sign-up with Claude** column in the Claude Console reads **Not approved**, the developer is allowed to request the review again.

To learn the reason, she contacts [Anthropic support](https://support.claude.com/en/articles/9015913-how-to-get-support); Anthropic doesn't email the result. A new request starts the same way as the first: from the organization's default workspace, with **Submit for review** under **Connectors** on the OAuth app's **Settings** tab.